An MCP tunnel on Claude Platform (research preview) accepts a CA certificate as pasted PEM text or as a `.pem`, `.crt` or `.cer` file no larger than 8 kB, whether chosen or dragged in. The Claude Console refuses private keys and anything other than a BEGIN CERTIFICATE block. A successful upload shows up as a fingerprint and expiry in the list, with the header's slot count going up. Both the button that opens this flow and the one that confirms it are labeled **Add certificate**; the first is under **Certificates** on the tunnel's detail page.